The `TaskUpdate` tool in Claude Code, Anthropic's agentic coding tool, gained the ability to delete tasks in version 2.1.20. That version also made the `/copy` command available to all users. In addition, it changed the `/commit-push-pr` skill to post pull request (PR) URLs to Slack channels automatically, when this is configured via MCP tools.